**Checklist before replacing a Claude Enterprise MCP tunnel CA**

*I'm booking a maintenance slot to replace our MCP tunnel's certificate authority. What, and who, should I line up beforehand?*

All of the certificate authority (CA) replacement procedures need four things:

* A terminal that has OpenSSL 3 and can access each install.
* If you'll run `helm upgrade`, the chart version and digest from your records. A recovered digest also works.
* An Owner, meaning someone with the Owner or Primary Owner role.
* Room for one more CA, since a tunnel is limited to two.

The Owner reaches the tunnel's page in claude.ai through **Organization settings > Tunnels** (https://claude.ai/admin-settings/tunnels). Its **Certificates** list shows whether there's room, so have the Owner check it early.